Twenty seconds for most calls and a full minute for one slower call is a setup that the Anthropic PHP SDK can express directly. Left alone, a non-streaming request to the Claude API times out after 10 minutes. The general limit is lowered when the client is constructed:

```php
use Anthropic\RequestOptions;

$client = new Client(requestOptions: RequestOptions::with(timeout: 20));
```

The slower call then passes `requestOptions: RequestOptions::with(timeout: 60)` to `$client->messages->create(...)`. Both values are in seconds, the unit of the `timeout` request option.